# Exercise: a WIF teardown function that survives being run twice

**Task.** A CI job removes a Workload Identity Federation (WIF) setup from a Claude Platform organization. The setup has one federation issuer (the registered OIDC provider), one service account, and several workspace-scoped federation rules that bind the issuer to that account. No other issuer's rules target the account. Jobs get retried, so write Python that is safe to repeat. The client authenticates with an `org:admin` OAuth token.

**Solution.**

```python
import anthropic

client = anthropic.Anthropic()

def teardown(issuer_id, service_account_id):
    rules = client.organization.federation.rules.list(issuer_id=issuer_id)
    rule_ids = [rule.id for rule in rules]

    for rule_id in rule_ids:
        rule = client.organization.federation.rules.archive(rule_id)
        print(rule.id, rule.archived_at)

    client.organization.federation.issuers.archive(issuer_id)
    client.organization.service_accounts.archive(service_account_id)
```

**Why the rules go first.** While a live rule references an issuer or a service account, archiving either one returns `400`.

**Why no rule is missed.** The optional `issuer_id` filter restricts the list to that issuer's rules, and iterating with `for` makes the Python SDK request later pages on demand. A TypeScript version would get the same effect from `for await`. Each `archive` call on a rule returns an object with `id` and `archived_at`, which the function logs.

**Why a second run is harmless.** Lists omit archived resources by default, so `rule_ids` comes back empty after a complete first run. The last two calls then archive resources that are already archived, and they succeed because archiving is idempotent.

**Follow-up.** How would you see the retired rules afterward? Archiving is a soft delete, so a list request with `include_archived=true` returns them.